Silence on an open stream has a limit in the Anthropic PHP SDK: once a Claude API stream has started, 5 minutes without data makes it fail by default. A different number of seconds can be chosen for the whole client or, as here, for a single call.

```php
use Anthropic\Messages\Model;
use Anthropic\RequestOptions;

$stream = $client->messages->createStream(
    maxTokens: 1024,
    messages: [['role' => 'user', 'content' => 'Hello, Claude']],
    model: Model::CLAUDE_OPUS_5_6,
    requestOptions: RequestOptions::with(streamIdleTimeout: 60),
);
```

The request option for this limit is `streamIdleTimeout`; `timeout` is the one for non-streaming requests.